Someone who wants to see sample steering events, the instructions that direct a Claude Managed Agent, for Anthropic's financial modeling template will not find them written out in the template's README. That README points instead to a JSON file. For Model Builder, in the `managed-agent-cookbooks/model-builder` directory of anthropics/financial-services, the file to open is `steering-examples.json`.